The `organization_id` query parameter of List Plugin Shares (`GET /v1/organizations/plugins/{plugin_id}/shares`, Claude Plugins API, Claude Enterprise only) lets certain keys read a child organization instead of the organization the key was created in. It works this way for a `read:org_audit` or `read:compliance_org_data` key created for all of a parent organization's linked organizations. The value is the child's UUID or its `org_`-prefixed ID, and anything else returns 400. An organization that is not a child of the key's parent, or where the Plugins API is not available, returns 404.